When a metric such as a company's revenue appears on several slides of a competitive landscape deck, it should read the same each time, carry the same number of decimals as the source, and be taken straight from the source file without recalculation. Claude is told to confirm these three points before finishing the deck. In the quality checklist of the competitive-analysis skill, part of the Market Researcher agent in Anthropic's financial-services GitHub repository, they appear under the heading data consistency.